`$.tool.call` in a Claude Code mod can run a foreground Bash or PowerShell command. If that command was already running when the user stopped the turn, and it reaches its timeout before the user's next input, Claude Code stops it at the timeout instead of moving it to the background. The call resolves with `isError` set, and the output includes this line:

```text
Ended instead of moving to the background: plugins' input is held, by a Stop or by the host's limits.
```

The mod should run the command again after the user's next input, from a `turn.complete` hook. This behavior requires Claude Code v2.1.304 or later.